Displaying a Claude Managed Agents session's progress in Go involves two pieces of data: what the agent says and which tool it is using. The tool's name is the `Name` field on `anthropic.BetaManagedAgentsAgentToolUseEvent`. The agent's words are spread across content blocks, each with a `Text` field, in the `Content` of `anthropic.BetaManagedAgentsAgentMessageEvent`. Both types belong to the Go SDK's beta API.

```go
for stream.Next() {
    current := stream.Current()
    switch event := current.AsAny().(type) {
    case anthropic.BetaManagedAgentsAgentToolUseEvent:
        fmt.Println("tool:", event.Name)
    case anthropic.BetaManagedAgentsAgentMessageEvent:
        for _, block := range event.Content {
            fmt.Print(block.Text)
        }
    }
}
```